A "Session not found" page in the Console can mean that a Claude Managed Agents link says `default` while the session lives in another workspace. Only API keys from the organization's Default workspace may use that word. Others must insert the workspace ID, taken from a config value or the Console URL bar, since the session response does not carry it. The corrected link, which lets a developer follow the session live without parsing the event stream, is `https://platform.claude.com/workspaces/{workspace}/agents/sessions/{session.id}`. Printed from Python:

```python
print(f"https://platform.claude.com/workspaces/{WORKSPACE_ID}/agents/sessions/{session.id}")
```